**Q: The consent tracker from Claude's material-contract-schedule skill is just names, statuses and dates, so I can circulate it freely, can't I? Same for a working draft of the schedule?**

No. The `material-contract-schedule` skill in the corporate-legal plugin (GitHub repository anthropics/claude-for-legal) warns about both documents. According to the skill, the consent overlay, which is the internal table of scheduled contracts that require consent, and any pre-delivery working draft of the material contracts schedule are derived from privileged diligence materials. They inherit the privilege and confidentiality status of those materials. The skill's warning is that "distribution beyond the privilege circle can waive privilege." Its wording covers the overlay as a whole and any working draft of the schedule that precedes delivery.